A freelance developer has a free afternoon to try automated content review and wants to know the setup, time and cost first.

The notebook for the Claude Cookbook guide "Content policy enforcement with Claude" requires Python 3.10+ and an `ANTHROPIC_API_KEY` in the environment or a `.env` file. It installs two packages and imports from `engine.py` and `pipeline.py`, which sit next to the notebook:

```python
%pip install -U "anthropic>=2.0.0" python-dotenv
```

```python
from dotenv import load_dotenv
load_dotenv()
from engine import evaluate, validate_document
from pipeline import compile_policies, compile_single_rule, extract_fields
```

The notebook makes real API calls to Claude. With defaults it takes roughly 10 to 15 minutes and costs about a dollar, and setting `RUN_FULL_EVAL=1` doubles that. The committed outputs come from a full run, so he can also read along without running anything.